`starting_date` and `ending_date` set the range that Get Chat Project Usage covers, and that range decides which `claude_proj_` projects it returns. A project with no chat activity between the two dates is left out, so a project ID from a report in Claude Platform's Usage and Cost Analytics API (beta, header `analytics-usage-cost-2026-08-24`) may have no name to match. If the project had chat activity outside the range, widening the range can return the name. January 1, 2026 is the earliest start. Java and PHP use `startingDate` and `endingDate`; C# and Go use `StartingDate` and `EndingDate`.